**Q: Edge cases in hookify's configure command: what if I select nothing, or a rule file can't be read or written?**

Both situations are covered in `plugins/hookify/commands/configure.md`, the hookify plugin command in anthropics/claude-plugins-official that enables or disables rules interactively. If you select no rules from the prompt, the command tells Claude to inform you that no changes were made. If a file read or write error occurs, Claude is told to report the specific error and to suggest manual editing as a fallback. Manual editing means opening the rule's `.claude/hookify.*.local.md` file yourself and changing `enabled: true` to `enabled: false`, or the reverse.